**Anthropic Python SDK 0.11.0: Google Vertex**

Version 0.11.0 of the Anthropic Python SDK (anthropic-sdk-python) came out on 2024-01-23 and added support for Google Vertex. That was the only feature listed for the release. Vertex work continued afterward: version 0.21.0 (2024-03-19) reported that the Vertex API was no longer in private beta, and version 0.30.0 (2024-06-26) added a credentials argument for Vertex.